Suppose you run `claude --worktree feature-auth` in a plain folder that git doesn't track, or in an SVN working copy. Claude Code isolates sessions in worktrees through git unless a `WorktreeCreate` hook supplies its own logic for creating the directory. When the current directory is not a git checkout and that hook isn't active either, Claude Code has neither mechanism available. It then reports the error `Can only use --worktree in a git repository`.